**Review notes: a skill draft before it goes to the team**

*Context: Dana created a shared project in Claude for Government Web and converted it into a skill in Claude Desktop connected to Claude for Government. A skill is a reusable set of instructions for one task. Her colleague Omar went over her process.*

**Conversion: done correctly.** Claude listed the project's steps, rules, and files and asked questions. Dana said what to keep and typed no passwords or private details. She selected **Save** on the skill file Claude wrote and noted the test requests it suggested.

**Read-through: missing.** Dana was about to send the file unread. She needs to open **Plugins**, then **Skills**, open the skill, and go through its description and all of its instructions. Three checks apply: the steps reflect how the team really works, nothing in it is a password or private detail, and agency policy permits sharing it.

**Test: redo it.** Her test ran inside the project. It belongs in a new conversation outside the project, using one of Claude's test requests. The skill's name should show in the reply's steps, which may need expanding. If it is absent, she should make the description more specific and retest.

**Distribution: follow the copy route.** From the open skill's menu, she selects the item beginning with **Show in** and copies the skill's folder. The skill file she sends comes from that copy. It can go to teammates, who each read the whole file and upload it with **Add** under **Skills**, or to an administrator, who can deliver it in a plugin.